**Prompt caching stores the request, not the response**

Prompt caching on the Claude API caches a request's content and leaves out the response generated for it. A tool-use loop with thinking shows this, where `cache=True` is shorthand for a cache-marked block:

```text
Request 2:
User: ["What's the weather in Paris?"],
Assistant: [thinking_block_1] + [tool_use block 1],
User: [tool_result_1, cache=True]
Response: [thinking_block_2] + [text block 2]
```

The cache here includes the user message, `thinking_block_1`, `tool_use block 1` and `tool_result_1`. Neither `thinking_block_2` nor `text block 2` is cached by this request.